An administrator at a game studio wants only the art and production units to work with Claude in Slack, and only in a few of their channels. She is looking for a single switch that handles both the people and the places.

With Claude Tag, in beta on the Team and Enterprise plans, these are two separate choices. The people side goes through Member Access, which is role-based, like any other Claude surface. She grants Claude Tag to the roles that cover art and production.

The places side is Claude's channel access, which is chosen channel by channel. A Primary Owner or Owner grants Claude access to the selected Slack channels. Making both choices lets the studio put Claude Tag where those groups' daily work already happens, instead of in every channel by default.